"How much would we save, roughly?" asks the owner of a bakery whose cake-order assistant runs on the Claude API. The consultant has the repository and nothing else, so her first reply is a question: does the assistant log `response.usage` per request?

The answer sets how precisely she may speak. Each savings idea has a ceiling, the most it could cut. With app-side usage logs, she can quote each ceiling as a percentage of the current bill. With a pure code read, meaning no logs, no usage and cost reports, and no bill total from the owner, she is limited to relative buckets such as "largest / medium / small" or an order-of-magnitude band, with no specific figures. A bill total reported by the owner would also unlock percentages, and usage and cost reports would support a dollar range labeled `measured`.